**Cowork organization switches in the Compliance API activity feed**

The Claude Compliance API lists a tenant's compliance activities at `GET /v1/compliance/activities`, and each activity has a type that names what happened. Several types come in enabled and disabled pairs, each pair tracking one organization-level Cowork setting. Three of those pairs are covered here.

The broadest pair concerns Cowork itself. `org_cowork_enabled` (object `OrgCoworkEnabled`) records that Cowork was enabled for an organization, and `org_cowork_disabled` (object `OrgCoworkDisabled`) records that it was disabled. Both objects have optional `previous_value` and `current_value` fields, each a boolean or null.

A second pair concerns where Cowork sessions run. `org_cowork_remote_enabled` means that running Cowork in the cloud was enabled for the organization, which allows members to run Cowork sessions in Anthropic-hosted remote environments. `org_cowork_remote_disabled` means that it was disabled, so members can no longer run sessions in those environments.

The third pair concerns approvals for connector tools. The "Always allow" option lets a member approve a connector tool that can make changes one time and have its later uses allowed automatically. `org_cowork_mcp_always_allow_enabled` records that the option was enabled for the organization. `org_cowork_mcp_always_allow_disabled` records that it was disabled, after which each use of a connector tool that can make changes requires approval. Read-only connector tools are not affected by this setting in either direction.

Of these three pairs, only the first lists `previous_value` and `current_value`. For the cloud and "Always allow" pairs, the activity type itself tells the direction of the change.